`ZoomVideoSDKVirtualAudioSpeaker` is the virtual audio class that the Zoom plugin's video-sdk/linux skill uses when a Zoom Video SDK for Linux bot runs on headless Linux. The skill, kept in the anthropics/knowledge-work-plugins repository, allocates the speaker with `new` and stores the pointer in `session_context.virtualAudioSpeaker`, where `session_context` is a `ZoomVideoSDKSessionContext`. The assignment comes before the call to `joinSession`.

```cpp
// For headless Linux - use virtual audio
ZoomVideoSDKVirtualAudioSpeaker* vSpeaker = new ZoomVideoSDKVirtualAudioSpeaker();
session_context.virtualAudioSpeaker = vSpeaker;

IZoomVideoSDKSession* session = video_sdk_obj->joinSession(session_context);
```